**Our team writes mostly Rust. Are we stuck with Anthropic's hosted checks for the Access Transparency transparency log, or can we verify it ourselves?**

Verification runs on your own infrastructure either way. The transparency log (in beta, read through the Compliance API) is a signed, append-only record of your organization's Access Transparency events. Anthropic's verifier for it, `axt-verify`, is open source at github.com/anthropics/axt-verify and ships as a single Go binary that you run yourself.

If you need your own implementation, follow Anthropic's documented verification checklist, which covers key fingerprints, checkpoint origin and signatures, append-only proofs and inclusion proofs. Build it on a library for tlog-tiles, the open C2SP format the log follows, and pick one that supports ECDSA note keys.